**Q: Where can I see how much Claude Tag is costing us over time? Finance wants a forecast for this month and a per-channel breakdown they can open in a spreadsheet.**

Open `claude.ai/analytics/claude-tag`, the Claude Tag section of your organization's Analytics dashboard. Pick a period and the page shows total spend and projected month-end spend, which covers the forecast. The spend-by-channel view has a CSV export for the spreadsheet. You also get DM versus channel spend, spend by kind of work, and any promotional credit.

Two details matter when you pass the numbers along. The data refreshes once a day, so it isn't a live view of Claude's activity in Slack. Billed figures are shown after your organization's discount.